**`model.inference_geo` on `anthropic_beta_agent`**

`model.inference_geo` is an optional string in the `anthropic_beta_agent` resource of the Anthropic Terraform provider. It sets the geographic region where model inference runs for the Claude Managed Agents agent. When it is unset, requests fall through to the workspace's `default_inference_geo`. Updates need care: `model` is replaced as a whole object, so an update that omits `inference_geo` clears the value.